**Claude Code email error during Entra ID authentication**

If the Claude Code CLI stops during authentication with an email mismatch error, and the organization is on an Enterprise plan or is a Console organization provisioned through SCIM, Microsoft Entra ID may be supplying the email from different attributes for provisioning and for SSO. The same SSO/SCIM email mismatch can also surface at login, when the address returned by the SSO callback isn't the one the person typed. In that case Claude shows "Check which account you're signed in to".